"Translate our 40-page employee handbook into Spanish," an HR manager types into a workplace assistant that recently moved to Claude Sonnet 5.6. She means to assign the job to a colleague, but the time estimate in the reply is far too short for a person.

When Claude Sonnet 5.6 is given a task, its time estimates usually assume that it does the work itself. The developer should have the prompt ask for a timeline when one is needed and say who will do the work, for example: "Give a timeline for one staff translator doing this by hand."

This is one case of a wider migration step. Instructions written for another model can work differently on Claude Sonnet 5.6, so the developer should review the assistant's other prompts too and check them against Anthropic's guide Prompting Claude Sonnet 5.6.